**`claude_enterprise_upgrade_credit_updated`**

`claude_enterprise_upgrade_credit_updated` is a Compliance API activity type about the monthly usage credit that an organization receives for upgrading from Claude's Team plan to the Enterprise plan. It is recorded when an organization admin cancels that credit or turns it back on, together with the recurring monthly charge that accompanies the credit.

```
GET /v1/compliance/activities?activity_types[]=claude_enterprise_upgrade_credit_updated
```